Aptos is Office's post-2023 default font, and Anthropic's pptx skill, the PowerPoint instructions for Claude in the anthropics/skills repository, says never to default to it. The skill gives two reasons. Aptos has no metric-compatible substitute in the environment where the skill's visual QA previews slides, and it is missing from older Office installs. That makes it unreliable on both ends: in the preview and on the user's machine.